The text `"LP tokens"` appears on an arrow in a TRES Finance transaction diagram when the real symbol meets one of three conditions: it runs past 10 characters, it includes a `+`, or it is a compound LP token. Shorter symbols fare differently. Those of 7–10 characters are kept provided the whole label, amount plus symbol, fits its space, and those of up to 6 characters (DAI or ETH, for example) are left unchanged. The rule belongs to the Claude Code skill `tres-tx-story`.